Tokens and redirects are two places where an authorization server can state its identifier, and both need attention when that identifier moves to a hostname like `https://auth.abc123.tunnel.anthropic.com` on a Claude Enterprise MCP tunnel. Where tokens carry it, configure the MCP server to allow the previous value alongside the replacement. Where the post-sign-in redirect carries it as RFC 9207's `iss`, anything short of an exact match makes Claude reject the sign-in. These changes prepare for the new `issuer` under split metadata.